**Q: Most of my day is spent in web apps and dashboards rather than in files on my computer. Does Cowork have anything for that kind of work?**

It does. In Anthropic's on-demand webinar "Cowork Workshop: Foundations," Claude in Chrome is presented as the way to use Cowork with web apps and dashboards. Cowork is the mode of Claude that, in Anthropic's words, goes beyond chat to delegate real, multi-step work, and the browser is one of the places it can gather context from. The webinar covers Claude in Chrome under the topic of using Cowork wherever your work lives. That topic also includes Claude for M365, which handles in-document editing across Word, Excel, PowerPoint, and Outlook.